The entity-compliance skill in Anthropic's corporate-legal plugin picks its mode from the flag given. With no flag or `--init`, Mode 1 initializes the tracker from the entity table. `--report` runs Mode 2, which surfaces upcoming deadlines and overdue items. `--update` runs Mode 3a, a manual status update, or Mode 3b when `--from-report` supplies an upload. `--sweep` runs Mode 3c, walking through unknown or overdue items one by one. `--audit` runs Mode 4, the full health audit, and `--export` runs Mode 5, producing a CSV or table export.